**The most common error in a morning downtime table**

A priced downtime table with `Other` in row 1 "tells the meeting the plant's biggest problem is a word," and it is described as the single most common way this morning report has been wrong. The remedy is to pull out events and minutes that are coded `Other` or have no code, report their share separately, and rank only named causes while noting that the ranking is incomplete by that share. Both the diagnosis and the remedy come from the `daily-production-report` skill of the Claude for Manufacturing plugin.